"The owner is deciding about cash, not pieces." That sentence explains why a unit count on its own is not enough in a reorder plan and why a dollar amount has to go with it. The rule, that Claude should not report units without dollars, is one of the prohibitions in restock, the reordering skill in the Small Business plugin that Anthropic publishes.